`com.anthropic:anthropic-java-mcp` is the coordinate for the Anthropic Java SDK's client-side MCP helpers. It is an add-on, so it is listed as a second dependency and `anthropic-java` stays in place to provide `AnthropicOkHttpClient`. Both entries carry one version, as in this Maven example:

```xml
<dependency>
    <groupId>com.anthropic</groupId>
    <artifactId>anthropic-java</artifactId>
    <version>3.27.0</version>
</dependency>
<dependency>
    <groupId>com.anthropic</groupId>
    <artifactId>anthropic-java-mcp</artifactId>
    <version>3.27.0</version>
</dependency>
```

The add-on has its own Java version requirement, which should be checked separately from the core library's minimum of Java 8.